**Providers as intended third-party beneficiaries**

"Providers," a term in Anthropic's Consumer Terms of Service that includes Anthropic's affiliates, licensors, distributors, and service providers, received a clarified status in the update effective April 15, 2024. Anthropic made clear that its Providers are intended third-party beneficiaries of specified disclaimers and limitations of liability. The clarification referred to those specified provisions in particular.